# How to grant GitHub repositories to Claude Tag channels with a bundle

In Claude Tag, a bundle holds repositories, and the places it applies to determine which channels can use them. These steps need the **Owner** role or the **Claude Tag Admin** permission in your Claude organization.

1. **Open or create the bundle.** Go to **Organization settings > Claude Tag** (claude.ai/admin-settings/claude-tag). Under **Claude's access**, select the **Bundles** tab. Open an existing bundle, or click **Add** to make a new one.

2. **Put repositories in it.** Under **What's in it**, click **Add** and choose **Repository**. When more than one GitHub account is linked, pick the **GitHub account** first. Search for the repository, select it, and click **Add**. If the dialog reads "Connect a GitHub account to your organization first.", no GitHub account has been linked yet.

3. **Or take the whole installation.** Selecting **Every repository in** for an account grants all repositories in that account's GitHub App installation, along with any added later. After you click **Add**, this option asks you to confirm with **Connect all**.

4. **Choose the places.** Under **Where it applies**, turn on the switch in the **Slack** row to cover every workspace and channel, or the switch in one workspace's row to cover that workspace. For a single channel, click **Add place**, choose the channel under **Where**, and click **Add**.

5. **Save.** Click **Save changes**.

6. **Try it in a new thread.** Once the repository is granted, start a fresh thread in the channel and name the repository in the first message.